**Q: First time with the Zoom Video SDK on Linux. Once I've created the SDK object, I can go straight to joining a session, right?**

No, there is a step in between. According to the Zoom plugin's video-sdk skill in Anthropic's knowledge-work-plugins repository, `initialize()` must be called before any other SDK operation, and joining a session is one of those. The entry point is `CreateZoomVideoSDKObj()`, which returns the `IZoomVideoSDK` singleton, the root object of the SDK. You then fill in a `ZoomVideoSDKInitParams` and pass it to `initialize()`:

```cpp
IZoomVideoSDK* video_sdk_obj = CreateZoomVideoSDKObj();

ZoomVideoSDKInitParams init_params;
init_params.domain = "https://zoom.us";
video_sdk_obj->initialize(init_params);
```

Only after that call do you move on to `joinSession()`.